Platform guides for Claude Managed Agents self-hosted sandboxes (beta) are published by sandbox providers and cover their own platforms. Guides exist for AWS Lambda MicroVMs, Blaxel, Cloudflare, Daytona, E2B, Fly.io, GKE Agent Sandbox, Modal, Namespace, Superserve, and Vercel. A self-hosted sandbox is where the agent's tool calls execute on infrastructure you control while Anthropic keeps running the agent.